**New model, new SDK or new API version: which Claude Code workflow to run**

Choose by what is changing. Adopting a newer model in code that already calls the Claude API is the job of `/claude-api migrate`, which has existed since before Claude Code v2.1.221. Facing the breaking changes of a new major Anthropic SDK version calls for `/claude-api upgrade`, included from v2.1.236. Preparing code for a newer API version and then sending requests on it is handled by `/claude-api api-version`, included from v2.1.307. All three belong to the bundled `/claude-api` skill and are typed at the Claude Code prompt.

```text
/claude-api migrate
/claude-api upgrade
/claude-api api-version
```